A company can use generative AI only to gain efficiency, or it can take AI as the premise on which its operations are redesigned. The second approach is the one attributed to Mizuho Financial Group in a Code with Claude session description, which says the group is "redesigning banking operations on the premise of AI, not just using generative AI for efficiency."